**Our runbook has one entry, "auth failure," for Managed Agents. Should I split it?** *On-call folks keep asking whether the key itself is broken.*

Split it in two, because Claude Managed Agents (beta) reports two distinct API key problems. Status 401 with error type `authentication_error` means the key was invalid or missing, so look at its value and at whether it was sent at all, either in the `x-api-key` header or as `Authorization: Bearer <key>`. Status 403 with error type `permission_error` means the key lacks permission for the operation that was attempted, so the thing to investigate is what that key may do. Both type names appear in the response body under `error.type`, which gives on-call staff a second way to choose the entry.